**Placement rules for mid-conversation system messages and effort changes**

The placement rules for mid-conversation system messages can extend to per-message effort, the Claude API beta that changes the effort level with an empty `system` message. The trigger is adjacency. When the effort message sits next to a `system` message that has content, the rules bind both of them. Having empty `content` doesn't exempt the effort message once it has such a neighbor, so its position has to be checked along with the other message's position.